**One customer demo needs an extra MCP server and a trimmed skills list. Do I have to clone my whole agent in Claude Managed Agents for that?**

No clone is needed. Session create in Claude Managed Agents (beta) accepts an `agent` value of type `agent_with_overrides`: you give the saved agent's `id` and add only the fields you want changed. The fields you can override are `model`, `system`, `tools`, `mcp_servers` and `skills`, so your two changes are covered. The shape, with optional fields marked `?`:

```
{type: "agent_with_overrides", id, version?, model?, system?, tools?, mcp_servers?, skills?}
```

The overrides apply to that one session, so other sessions that use the agent don't receive them. `version` is optional in this form and can be left out.